Before linking her music and grocery apps to Claude, a yoga instructor has three plain questions: where her information goes, what those apps can see, and whether she can undo the link later.

Anthropic covered all three in its April 23, 2026 announcement about connectors, the links between Claude and outside services. Connecting a service gives Claude access to it on the user's behalf. According to Anthropic, data from the connected app isn't used to train Anthropic's models. The app also doesn't see the user's other conversations with Claude, so her unrelated chats are not visible to the grocery service. Finally, the user can disconnect the service at any time. If she connects Spotify or Instacart and later changes her mind, she can remove that connection whenever she likes.